Resend everything except the environment, then tell an organization owner that the channel differs from the configuration. That is how a version-control sync should respond when the Claude Tag API (beta, limited to Claude Enterprise organizations) refuses a Slack channel's environment because of a restricted runner pool, meaning one open to only some members and picked by an owner in claude.ai. The refusal to watch for in the sync code is `runner_pool_restricted`.